**How precisely to identify an MCP server**

An MCP client choosing an identifier for the server it wants to reach SHOULD pick the most specific URI available to it, according to the Model Context Protocol authorization specification (2026-07-28). The identifier follows two OAuth standards: its definition is the resource identifier in RFC 8707 Section 2, and it lines up with the `resource` parameter used by RFC 9728 for Protected Resource Metadata. MCP calls this identifier the canonical server URI.